Olu installed his own Claude Code mod, which watches telemetry records, and the hook never fires when he signs in with his company's Enterprise login. He runs Claude Code v2.1.328, and the registration is correct:

```js
on('telemetry.log', { to: 'collector' }, hook);
```

The cause is who installed the mod. Some sessions load Claude Code's built-in guard, such as those on a Team or Enterprise login. On v2.1.328 or later, a `telemetry.log` hook doesn't run in those sessions when the mod was installed by its author or by another user. Changing the code or having a coworker reinstall it won't help. Olu asks his organization's administrator to install the mod as the organization's own, which is what lets the hook run where the guard is loaded.